**Q: Sonnet 5 safety testing results: where?**

Read the Claude Sonnet 5 system card, the Anthropic document that records the safety evaluations and the deployment decisions for that model. It lives on Anthropic's main website:

https://www.anthropic.com/claude-sonnet-5-system-card

The name is easy to confuse with "system prompt," but the two are different things. The system card covers how Claude Sonnet 5 was evaluated for safety and what was decided about deploying it. The system prompt is the instruction text that Claude Sonnet 5 uses on claude.ai and the Claude apps, and it appears in the Claude Platform release notes. For a question about safety evaluations of `claude-sonnet-5`, the system card is the one to open.